**Q: I'm browsing `claude-code/mods/` in anthropics/claude-code-playground. Is that whole directory one big plugin, with the subfolders as parts of it?**

No. The `claude-code/mods/` folder has one folder per mod, and each of those folders is a complete plugin by itself. A mod here means a Claude Code plugin with a hooks module that can alter Claude Code's behavior and draw its own UI. Inside every mod folder is a README, based on the repository's `_template/README.md`, that explains how the mod was built. To learn how `token-weather` was made, for instance, you would read the README in `token-weather/`. That one folder can also be loaded alone from inside `claude-code/mods`:

```bash
claude --plugin-dir ./token-weather
```